Henrik's team builds desktop software on Windows, and he is porting a colleague's config-comparison skill so its commands run in PowerShell. The skill compares files with `diff`, and he assumes an exit code of 1 will be tolerated whatever the shell.

Claude Code skills can run shell commands with `` !`<command>` `` and insert the output before Claude reads the skill; a failed command aborts the invocation. Exit code 1 from certain search and comparison commands counts as a normal result, but which commands qualify depends on the shell. With `shell: powershell` in the frontmatter and the PowerShell tool enabled, the set differs from the default `bash` set: it includes `grep` and `git diff`, but not `find` or `diff`. Henrik rewrites the comparison around a covered command:

```yaml
---
name: config-check
description: Review configuration changes
shell: powershell
---

Changes: !`git diff`
```